Claude Platform's cache pre-warming fills the prompt cache, the store of prompt prefixes that the API can resume from, before any user has sent a real request. The content loaded this way is the system prompt or the tool definitions. Its purpose is latency: it can reduce the cache-miss penalty that the first user interaction would otherwise face, and that lowers time-to-first-token (TTFT), the wait before a reply begins. It is aimed at latency-sensitive applications.